The `operator` key in a hookify rule condition says how a field is compared with a pattern. Hookify, the Anthropic plugin for building hooks from markdown rule files, supports six operators:

- `regex_match`: the pattern must match; this is the most common operator.
- `contains`: the string must contain the pattern.
- `equals`: exact string match.
- `not_contains`: the string must not contain the pattern.
- `starts_with`: the string starts with the pattern.
- `ends_with`: the string ends with the pattern.